Lift hours, lesson packages, rental sizes, shuttle routes: the system prompt behind a ski resort's guest chat has grown very long. One paragraph near the top tells Claude Opus 5 to be brief, and the developer wonders whether a single early mention is enough with so much material after it.

For a long system prompt, the recommended pattern on Claude Opus 5 is to say it twice. Keep the main conciseness instruction, and pair it with a short reminder placed near the end of the prompt:

```text
<tone_preference>
Keep outputs reasonably concise.
</tone_preference>
```

The reminder accompanies the fuller instruction rather than replacing it. Explicit prompting matters here because Claude Opus 5's default user-facing responses run longer than prior Opus models', and lowering the effort parameter, which governs how much the model thinks, does not reliably shorten what guests see.